`fibery-health` is the checking component of the Fibery plugin for Claude. The plugin's marketplace listing says it checks the health of a Fibery workspace or of a single Space, including how it is built. Among the structural problems it looks for are copied, test and empty Spaces and databases, missing descriptions, status kept in selects, wrong state types and twin select options.